**Do I have to dig out the text block myself in Rust?**

*In Ruby I search the response content for the text block and parse the JSON by hand. I figured the Claude Rust SDK would need the same loop. Does it?*

It doesn't. The Rust response has a `parse_output()` method that parses a structured output, meaning a response that follows the JSON schema you sent. When you supplied a raw schema, you can read the result into a `serde_json::Value`:

```rust
use serde_json::Value;

let response = client.messages().create(params).await?;

let contact: Value = response.parse_output()?;
println!("{contact:#}");
```

In this snippet, `params` is a request whose `output_config` carries your schema. With a contact schema, the program prints JSON such as:

```json
{
  "name": "John Smith",
  "email": "john@example.com",
  "plan_interest": "Enterprise",
  "demo_requested": true
}
```